Hamid's data-pipeline agent lets a model review shell commands and network requests, and his approval code decides leftover requests by its own rules. He needs to spot the cases where that model review did not happen.

He is using the `"auto"` permission mode of the TypeScript Agent SDK. From v0.3.339, the `canUseTool` permission callback receives `autoModeUnchecked` when Claude Code asks the app in place of auto mode's safety check. The option's type is `true`, so it is either present or absent, and it relates to `askWhenAutoModeCannotCheck`. When it is present, the app should show the request to a person.

```typescript
import type { CanUseTool } from "@anthropic-ai/claude-agent-sdk";

// askPerson and appRules are the app's own functions
const canUseTool: CanUseTool = async (toolName, input, options) => {
  const ok = options.autoModeUnchecked
    ? await askPerson(toolName, input)
    : await appRules(toolName, input);
  return ok
    ? { behavior: "allow" }
    : { behavior: "deny", message: "Declined." };
};
```